Once a month, a public library sends tens of thousands of book blurbs to Claude for tagging as one Message Batch. The developer uses API tracing to debug the library's live chat and doesn't want the tagging run to bury those traces.

The December 10, 2026 release notes reported that the Claude API emits `anthropic.messages.create` spans for the requests in a Message Batch when it processes them. A large batch can send many spans, and with Full content, those spans include the requests' prompts and replies.

The opt-out works per batch. The developer sends the batch's create request with a `traceparent` header that has the sampled flag off, which turns off these spans for that batch. A small trial batch that the developer does want to inspect is created without that opt-out.